**Q: If Claude pulls a company from Prospector while researching it, that company ends up in our Common Room workspace, right? I'd hate to clutter things up.**

No, a lookup leaves your workspace as it was. According to the account-research skill in the Common Room plugin, reading from Prospector adds nothing to the workspace. Prospector is where the skill looks up companies that have no record in your workspace, and the skill says it holds only companies that aren't in your workspace.

Saving is a separate step. After the research, Claude is told to ask whether you want the company saved to Common Room, and it creates the organization only if you agree.